**Q: Planning to drop to a lower Claude plan soon. Does my unused limit reset come with me?**

It doesn't carry over. If you downgrade your Claude plan before using a limit reset, the reset is no longer available, and the same happens if you cancel. A limit reset is an offer that Anthropic occasionally gives to eligible plans to restore usage, and you don't need to have reached a limit to use it. To get the benefit, use it before changing plans: open Settings > Usage in Claude on the web, Claude Desktop, or Claude Mobile and click "Reset for free" in the **Limit resets** section.